Banner Health, at the time of Anthropic's case study, was expanding the chart preparation capabilities of its BannerWise AI platform to specialties including neurology, cardiology and infectious disease. The team was developing an automation agent using Anthropic technology to streamline the workflow, and the organization was exploring Claude Code for software development. Future applications were planned for customer experience centers, revenue cycle operations and supply chain management.